An agent on Amazon Bedrock that is meant to work with a memory store needs a matching tool in its Terraform definition. Under the beta Anthropic Terraform provider, every item in an agent's `tools` is keyed by its type, the way `{ agent_toolset_20260401 = {} }` is. For memory on Claude Managed Agents on Amazon Bedrock, where the provider block sets `platform = "bedrock"`, the type to add is `memory_toolset_20261030`, written like this:

```hcl
{ memory_toolset_20261030 = {} }
```